**Experiment plan: is the reasoning block in our Claude prompt doing anything?**

**Background.** The opening text of our Claude API agent's prompt has been cleaned up, except for a block that forces a reasoning ritual. Nobody knows whether the block is load-bearing, that is, whether results depend on it.

**Step 1, no new runs.** Take an engagement census ahead of any edit. Tally the block's artifacts across existing transcripts, then deduct the number of times the marker occurs in the prompt, since otherwise fixed text passes for model activity. Do the same for every other scaffold instruction, as compliance varies from one instruction to the next. In one measured case the ritual never appeared in any run, yet a plan-file instruction was followed in 17 runs out of 20.

**Step 2, two cells.** A cell is one configuration run on the eval. This two-cell ablation is cheap:

| Cell | Prompt |
|---|---|
| A | cleaned opener alone |
| B | cleaned opener plus the reasoning block |

**Reference outcome.** When this comparison was measured on a forced-reasoning ritual, cost differed by no more than 2% and the cells tied exactly on the held quality gate. The partial-credit diagnostic did move.

**Wording agreed in advance.** If our result matches, the write-up names the metric on which the cells tied and calls the block dead weight only at the scale the test could detect. The reference figures come from a benchmark eval with no model version attached, so our verdict rests on our own runs.